**Fallback's most common dead end**

Fallback on the Claude API retries a refused request on another model. When a refusal is returned anyway, the most common of the likely causes is that every model declined. The response in that case is the refusal from the last model, and its `model` field names that model. After confirming the cause in the response, a developer can retry on another model directly, provided that the refusal category allows it.